**An unadvertised issuer parameter still gets checked**

Some authorization servers start sending the issuer parameter `iss` before their metadata says they do. An MCP client following the 2026-07-28 authorization specification neither ignores such a value nor rejects it for being unadvertised. It matches the value against the issuer recorded before the redirect, exactly as it would if `authorization_response_iss_parameter_supported` were `true` instead of `false` or missing. The Model Context Protocol bases this choice on RFC 9207 Section 2.4's local-policy provision. In every case with `iss` present, the method is simple string comparison from RFC 3986 Section 6.2.1.